**I'm new to monday.com and just came across it in the Claude marketplace. What do teams actually use it for? Is it only a to-do list?**

It is described as more than that. The monday.com listing in the Claude marketplace says that teams of people and agents use monday.com in two roles. The first is a task tracker and project tracking hub, where they plan campaigns and events, track milestones, dependencies and workload, manage approval workflows and request intake, and share status updates across projects and portfolios. The second role is a CRM, meaning a customer relationship management system, which the listing says teams use for managing leads, contacts and deals.